**Just rotated our Inference hooks signing secret, and a few incoming requests are still signed with the old one. Bug?**

That is expected behavior. In Inference hooks (Claude Enterprise), the signing secret lets your AI security server verify the signed requests it receives. After you click **Rotate secret**, requests signed with the previous secret can keep arriving for a brief time.

Your server has to handle that switchover in its signature verification. Keep in mind that a request is never signed with both secrets, so a late request signed with the old secret carries no signature from the new one. The old secret also can't be retrieved once you rotate, so plan the server's handling before you click the button.